Some Claude Managed Agents jobs end in a single thing that can be checked: a dataset, a pull request, a report or another artifact. For these, the harness can grade the result against written criteria and keep iterating on it. The criteria form a rubric, and this way of starting a session is called an outcome. Vague wording like "a good report" should give way to explicit items that can each be graded alone, for instance "a CSV with a numeric `price` column per SKU".